**How do I stop Claude Code from running off in the wrong direction on big jobs?**

Twice now I've asked for a feature, Claude misread what I meant, and I ended up reviewing edits spread all over the repo. Is there a way to catch that earlier?

**Answer:** Begin with plan mode whenever a task touches more than a couple of files. In Claude Code you reach it by pressing Shift+Tab twice (the first press enters acceptEdits). There you ask Claude to describe its approach without changing anything, and you read that plan before any code is edited. The benefit is timing: a misunderstanding shows up in the plan, where you can fix it in conversation, before it grows into something like a twelve-file diff.